`https://portal.anthropic.com/partner-login/aws` is the start of the link that opens Anthropic's Verification Portal during an Enterprise Frontier Safeguards (EFS) platform application on Amazon Bedrock. The applicant, a company serving Claude to its own customers through Bedrock, adds the `applicationToken` returned when the application was started:

```text
https://portal.anthropic.com/partner-login/aws#applicationToken=<application token>
```

The completed link has to be opened within an hour, and it should be handled as a secret.